Reminders in Cowork let you ask Claude, inside a task or a project's thread, to remind you of something or to check on something later. They are available when your organization deploys Claude Desktop with its own model provider. Write a request such as "Remind me at 3 PM to call Dana," and at that time Claude continues in the conversation where you asked. Claude can also schedule one for its own use in that task or thread, for example to look again at whether a download has finished.